**Briefing: what the Epiq AI plugin exposes and how access is governed**

Anyone reviewing the Epiq AI plugin before adding it to Claude can start with two items on its Claude marketplace page (claude.com/marketplace/plugins/epiq-ai): the set of tools it provides and its statement on permissions.

**Context.** The listing presents Epiq AI as a way to accelerate fact research in legal and compliance matters. It does so, by the listing's account, by bringing Epiq AI™ project and matter information directly into Claude.

**Tools.** A tool here is a named operation supplied by the plugin. There are five, given below in the order of the listing:

1. `list_collections`
2. `list_my_accounts`
3. `list_projects`
4. `search_documents`
5. `search_entities`

Each name is a verb joined to an object. The verb is "list" for collections, the user's accounts and projects, and it is "search" for documents and entities. That makes three listing tools and two search tools.

**Access.** On data security and governance, the listing points back to Epiq AI itself. It states that both are ensured "with the same Epiq AI permissions and controls". The operative word is "same": according to the listing, the plugin applies the permissions and controls that Epiq AI already has. This is the listing's own claim about the plugin, and a reviewer's notes should attribute it that way.